The Verification Portal is where you can link an AWS account (for Amazon Bedrock) or a Google Cloud project (for Claude Models on Google Cloud (Google managed)) to the Anthropic organization that creates your user profiles, the records whose IDs attribute Claude requests to end customers. The portal checks for an existing link first. If the account or project is already linked to another organization, the portal refuses it.